Form mode elicitation, in which a Model Context Protocol (MCP) server collects structured user input through the client, carries a firm restriction in the 2026-07-28 specification. Servers MUST NOT use it to request sensitive information such as passwords, API keys, access tokens or payment credentials. Any interaction involving that kind of information MUST use URL mode instead, which directs the user to an external URL so that the data does not pass through the MCP client.